`GET /v1/organizations/plugins/{plugin_id}/versions/{version}/content` serves a plugin version's `.zip` exactly as the Claude Enterprise Plugins API stored it. For an organization-owned plugin in a `manual` marketplace, that file can go straight back up, unchanged, as a new version through `POST /v1/organizations/plugins/{plugin_id}/versions`. One condition applies: the archive has to meet the upload requirements in force now, at the time of the new upload.